A party licensed only to "use" a deliverable holds narrower rights than one licensed to "use, modify, and create derivative works." Because the verbs in a grant change its breadth, the grant should be checked against the scope of what is actually being licensed. Anthropic's claude-for-legal repository builds this check into the `/ip-clause-review` skill of its ip-legal plugin, which instructs Claude to make the comparison during its cross-clause consistency review.